**Q: I assumed the distinct chat counts in Claude's user analytics were exact when I pull a whole month. Is that right?**

Not for all of them. When you pass `starting_date` to `GET /v1/organizations/analytics/users` (Claude Enterprise plan, API key with `read:analytics`), you are in date-range mode, where activity is rolled up over the window. In that mode six `chat_metrics` fields are approximate, with typical error under 2%: `distinct_conversation_count`, `distinct_projects_used_count`, `distinct_shared_artifacts_viewed_count`, `distinct_skills_used_count`, `distinct_connectors_used_count` and `distinct_files_uploaded_count`.

Your code should also handle null. Each of the six is typed as number or null and comes back null on aggregated rows where a distinct count cannot be computed.

```
GET /v1/organizations/analytics/users?starting_date=2026-09-01&ending_date=2026-10-01
```